On her first day with a new computer, Fatima, a researcher, pulled her projects in from Claude for Government Web, the web app. Later she imports the zip file from her old computer's Claude Desktop and worries about seeing every project twice.

Claude Desktop for Claude for Government checks for this. If the web app import already brought some of the zip file's projects to the computer, a dialog lists them after she clicks **Import as my own**. Clicking **Merge into existing** leaves her with each project once. Her answer covers every project listed, so she doesn't decide project by project.

Where a file or the instructions differ between the two, the zip file's version goes in a `From the imported file` folder inside the project's folder, which is where Fatima can look for it.